**Primary Owner and Owner: who manages Claude Code server-managed settings**

Primary Owner and Owner are the two organization roles that can manage Claude Code server-managed settings, the configuration that Claude Code clients fetch from Anthropic's servers on Claude for Teams and Claude for Enterprise plans. People in these roles view and edit the configuration under **Organization settings > Claude Code > Managed settings** in the claude.ai console. Access should be limited to trusted personnel, because a settings change can apply to all users in the organization.